**Is `max_budget_usd` a hard spending cap?**

*I set it to 5 in the Python Agent SDK and told my manager a run can never cost more than $5, resumed sessions included. Was I right?*

No, on both points. The `max_budget_usd` option in `ClaudeAgentOptions` (`float | None`, default `None`) stops the query when the client-side cost estimate reaches that USD value. The estimate can pass the value, so leave headroom below your true limit.

It also counts only the call's own spend. Totals restored from a resumed session don't count toward it, so it doesn't limit a session's combined cost across resumes.

```python
from claude_agent_sdk import ClaudeAgentOptions

options = ClaudeAgentOptions(max_budget_usd=4.0)  # set below a $5 limit
```